Fewer homeowners called Dana's roofing company this month: 42 inquiries, against 50 the month before. She wants to know whether a drop of that size is a mild slip or a serious one. The growth-pulse skill in Anthropic's small-business plugin covers this in its funnel conversion view, where one measure is lead volume versus the prior period.

By default, lead volume is green when flat or growing, yellow when down 0% to 20%, and red when down more than 20%. Dana's fall from 50 to 42 is 16%, which lands in yellow. Had inquiries dropped to 38, a 24% fall, the status would be red. The skill's thresholds file describes these cutoffs as small-business defaults and says they should be tuned to the owner's actual targets.